The guides "Prompting Claude Sonnet 5" and "Prompting Claude Opus 4.8" from Anthropic overlap in five topics: response length, effort and thinking-depth calibration, tool use triggering, literal instruction following, and design and frontend defaults. The Claude Sonnet 5 guide presents them as differences from Claude Sonnet 4.6. The Claude Opus 4.8 guide adds a sixth topic, subagent control, which does not appear in the list for Claude Sonnet 5.